Operators of Claude Code self-hosted runners should update the runners before users' CLIs update, and should make sure the key used with `--git-ssh-rewrite ssh.bitbucket.org` can access bitbucket.org repositories, because the option covers those sources too as of version 2.1.335. In that release Claude Code started regarding ssh.bitbucket.org as Bitbucket Cloud. As a result bitbucket.org is the source that sessions name and the value in OpenTelemetry repository attributes, and `--teleport` matches such sessions.